One claude.ai session can be all an attacker needs to read MCP tunnel requests in Claude Enterprise, if it belongs to an Owner or Primary Owner, who can create both tunnel tokens. Two other combinations give the same result: a connect token with a setup token, which allows adding a certificate authority (CA), and a connect token with the private key of your CA or server certificate. In each case the attacker runs a proxy that Anthropic trusts and sees the requests, including OAuth tokens. This is proxy impersonation, which the tunnel's TLS session doesn't stop.